A developer working on GitHub can bring in Anthropic's coding agent by tagging @claude, and a developer working locally can reach the same tool from a terminal or from an IDE. The tool available through these three routes is Claude Code, which takes natural language commands to execute routine tasks, explain complex code and handle git workflows.